Picture an application that builds a single HTTP client, uses it to reach other services, and also hands it to `Anthropic(...)` as `http_client`. On `anthropic` Python SDK 1.x that client must come from `httpx2`, the `httpx` fork, since an old `httpx` client raises `TypeError` at construction. Applications that share clients, transports or exception types in this way are better served by a process-wide alias than by editing imports module by module. Placed ahead of every `httpx` or `httpcore` import, that alias is `httpx2.alias_httpx()`.

```python
import httpx2

httpx2.alias_httpx()

import httpx
from anthropic import Anthropic

shared = httpx.Client()
client = Anthropic(http_client=shared)
```